"If we spot a scam in someone's inbox, does the rest of our defense learn about it?" Amara, a security analyst at a retailer, puts this question to her manager while they review vendors. She worries about tools that each keep their findings to themselves.

In Doppel, the social engineering defense platform powered by Claude, the three defenses are connected. Digital Risk Protection, Email Security, and Human Risk Management all share one component, which Doppel calls the Superintelligence Layer. Doppel's Claude Marketplace listing states the effect: "a threat seen anywhere strengthens defenses everywhere." The listing says this breaks the social engineering attack chain before phishing becomes a breach. For Amara's case, the claim is that a threat seen by Email Security also strengthens Doppel's work against attacker infrastructure and its hardening of people and agents, because the layer is common to all three.